**Connecting VS Code's own Claude Code sessions to Chrome**

Claude Code sessions that belong to the VS Code editor can be connected to Claude in Chrome through a single switch, and they continue to ask before taking browser actions. The switch is the one labeled "Enabled by default". Version 2.1.287 of Claude Code extended it to the editor's sessions on October 1, 2026.